Scheduled tasks in Claude Cowork, which run recurring work on a schedule, have access to connected tools, skills, and installed plugins. Common uses include daily briefings that summarize the past 24 hours of messages, emails, or calendar events from connected apps such as Slack or Gmail, and weekly reports compiled from Google Drive, spreadsheets, or connected tools. They also suit recurring research on topics, competitors, or industry news, periodic sorting, cleanup, or processing of files in a chosen folder, and status updates or standup summaries drawn from connected project management tools.